**Tool Reference: The CB Insights Plugin for Claude**

The CB Insights plugin, which appears in the Claude marketplace under the tagline "Predictive intelligence on private companies," lists 15 tools. Its marketplace page is claude.com/marketplace/plugins/cb-insights, and the plugin can be added to Claude from there. The tool names fall into three groups by their prefixes.

Two names begin with `api_`:

- `api_chatcbi`
- `api_rag`

One name begins with `company_`:

- `company_advanced_search`

The remaining 12 names begin with `get_company_`. In alphabetical order, as the listing gives them, they are:

1. `get_company_acquisitions`
2. `get_company_competitors`
3. `get_company_exits`
4. `get_company_funding`
5. `get_company_investments`
6. `get_company_investors`
7. `get_company_markets`
8. `get_company_news`
9. `get_company_outlook`
10. `get_company_profile`
11. `get_company_relationships`
12. `get_company_revenue`

Two plus one plus twelve gives the total of 15, so the `get_company_` family makes up four fifths of the list. Some of these names are easy to confuse. `get_company_investments` and `get_company_investors` are separate tools, and both are distinct from `get_company_funding`. Likewise, `get_company_acquisitions` and `get_company_exits` are listed individually. Most of the suffixes are plural, but five are not: funding, news, outlook, profile and revenue. The search tool is spelled `company_advanced_search`, with no `get_` in front of it.